Gareth's organization provides a managed connector to its issue tracker. He then installs a Claude Code plugin that bundles its own MCP (Model Context Protocol) server for the same tracker. He expects two connections to one service and wonders whether he must edit the plugin to remove its copy.

No edit is needed with Claude Code 2.1.83 or later. The release of March 25, 2026 changed how such overlaps were handled: plugin MCP servers that duplicated an org-managed connector were suppressed instead of running a second connection.

Gareth keeps the plugin installed and works through the connector that his organization manages. If he notices that the plugin's own server for the tracker is not running, the suppression of the duplicate explains it. Running `claude --version` tells him whether his installation includes the change.